Research preview is the availability status of MCP tunnels on Claude Platform, the feature through which requests from Anthropic reach an upstream MCP server via a proxy that you run. Trying the feature starts with an access request at https://claude.com/form/mcp-tunnels. Claude Enterprise has its own separate guide, titled "MCP tunnels in Claude Enterprise", which is the place to look for that product.